**Will upgrading the `ant` CLI break my `ant beta:organization` scripts?**

*Heard the Admin API left beta. Do I have to rewrite everything at once?*

No. The September 30, 2026 releases kept `ant beta:organization` and the SDKs' `client.beta.organization`. They also took Claude Admin API methods out of beta, callable under `ant organization` and `client.organization`.

The methods covered organization info, members, invites, workspaces, API keys, rate limits, service accounts, workload identity federation, customer-managed encryption keys, and compliance settings.

The change arrived in `ant` CLI 1.37.0, Python SDK 1.10.0, TypeScript SDK 0.130.0, C# SDK 12.52.0, Go SDK 1.77.0, Java SDK 2.67.0, PHP SDK 0.53.0, and Ruby SDK 1.75.0. In those versions both namespaces exist, so you can move scripts over one at a time.